# Cortex AppSec (Palo Alto Networks): A Security Plugin for Claude Code

Cortex AppSec (Palo Alto Networks) is a plugin for Claude Code that appears in the Claude plugin marketplace. Its listing describes the purpose in one sentence: "Shift security left in Claude Code with real-time SAST guardrails and supply chain package risk enrichment powered by Cortex AppSec."

Two pieces of security vocabulary appear in that sentence. To shift security left is to move security work earlier in software development. SAST stands for static application security testing, the analysis of code without running it. The listing therefore names two capabilities, real-time SAST guardrails and supply chain package risk enrichment, and it credits Cortex AppSec with powering them.

## The three components

Under the heading "What's included", the listing names three items.

The first is called Cortex Appsec, written with a lowercase "s", unlike the plugin's title. The marketplace marks this component with the label "Sends data to another service".

The other two are named for the moment at which they run relative to a tool call, which is a single use of a tool. PreToolUse runs before a tool call. PostToolUse runs after a tool call. Between them, the plugin has a component on each side of a call.

The labels carry different kinds of information. The one on Cortex Appsec concerns where data goes, while those on PreToolUse and PostToolUse concern timing. A developer reading the listing learns from them that the plugin runs at two points around tool calls and that one of its components sends data to another service.